A Claude Cowork prompt for an ad-hoc data question works well in this form:

```
Here's the question from the business: "Why is gross margin down in EMEA this quarter?" Write the SQL to answer it, run it against the warehouse, and tell me what's driving the move. Then give me the chart spec to add to the dashboard so nobody has to ask again.
```

Pasting the question verbatim keeps the answer in the stakeholder's terms. "What's driving the move" asks for the breakdown: which segment, which change, which date. The chart spec is a reusable output that the asker can refresh themselves next time.